**Q: My understanding is that the TikTok for Business integration for Claude is built on MCP. Is that right?**

That's right. The integration's Claude marketplace listing describes the TikTok for Business MCP Server as "a standardized bridge built on the Model Context Protocol (MCP)." According to the listing, the server enables developers and advertisers to connect Claude directly to the TikTok Ads platform. The two ends of the bridge are therefore Claude and TikTok Ads, and the two groups of users the listing names are developers and advertisers. The server exposes advertising functions as tools, which AI agents use to manage, optimize and report on TikTok advertising.